Claude Platform on AWS is billed through AWS Marketplace. It is managed in the AWS Console and in the Claude Console at `platform.claude.com`, which is accessed through the AWS Console. Claude in Amazon Bedrock differs on both points: it is an AWS-native service, billed as AWS service usage and managed in the Amazon Bedrock console.